**My C# MCP server uses `AddJwtBearer`, but our authorization server issues opaque tokens. What do I swap in?**

Start with your authorization server's own ASP.NET Core library, if one exists, and use it in place of `AddJwtBearer`. If there's no such library and the authorization server supports token introspection (RFC 7662), use `AddOAuth2Introspection` from the NuGet package `Duende.AspNetCore.Authentication.OAuth2Introspection`.

One check doesn't come with the Duende handler: it doesn't validate `aud`, the token's audience. Do that yourself in the handler's `OnTokenValidated` event. A Model Context Protocol (MCP) server must reject an introspected token unless `aud` is present and contains the expected audience, which is usually the server's URL.